**Instructions instead of error codes**

When an availability query fails, a generic 403 serves a commerce agent less well than a message reading "Include a product ID when querying availability." Error handling is an especially relevant case of a broader practice: shaping what a tool sends back. The tool keeps only the fields the model reasons with, discards extras such as image URLs on each search row, reshapes raw responses as needed and adds a next step if the data doesn't make one obvious. Anthropic's "A guide to the anatomy of effective commerce agents" sums this up as "Tool results are context."